One cause of `null` in both `fallback_credit_token` and `fallback_has_prefill_claim` on a Claude refusal is that the request used Resumable Messages. Those two fields belong to fallback credit (beta on the Messages API), which makes a retry on a different model cheaper. Resumable Messages supplies an equivalent credit through its own resumption token. The restriction also covers sending: `fallback_credit_token` is not allowed on any request that enables `resumption`.